A senior accountant at a software reseller has to show, in this month's close package, how one balance-sheet account got from its opening figure to its closing figure. The reviewer will want every piece traced back to the books.

A roll-forward schedule does this, and the `roll-forward` skill in the Month End Closer plugin, available in the Claude marketplace, builds one for a balance-sheet account. The schedule follows a fixed equation: beginning balance plus activity less reversals equals ending balance. Each of those components is tied to the general ledger (GL), which gives the reviewer the trace back to the books. The skill is intended for month-end close packages like the one he is preparing.